**Three "Enduring Principles" for Code, Test and Deploy**

Jason Clinton, Deputy CISO at Anthropic, attached an enduring principle to each lifecycle stage in "How Anthropic secures its AI-native software development lifecycle" (July 21, 2026). The entries below cover three consecutive stages.

**Code: close the loop and bound the agent.** For an AI-native organization, shifting left (moving security earlier) means feeding each discovered vulnerability back into the instructions that customize how Claude generates code. The principle also calls for limiting the blast radius, under the Principle of Least Agency, and restricting what an agent can access with hard boundaries as appropriate. Clinton points to remote coding as an adaptation: once used mainly to contain IP, it is being adopted by more mature AI coding teams to contain agents.

**Test (CI): control automated review as its own risk.** Automated reviews carry a different type of risk, and the controls are multiple gates plus agents with separate context windows. Humans stay in the loop, at places that may differ according to the nature of the codebase. When continuous integration does break at Anthropic, Claude Tag responds first to the CI/CD failure.

**Deploy (CD): match dynamic testing to deployment cadence.** Clinton says fewer vulnerabilities now reach this stage, but the survivors are among the most subtle and difficult to catch. Anthropic's staging environment hosts external pentesting for major launches and periodic dynamic application security testing (DAST) for logic bugs that static scans miss or cannot see. As of the article, Anthropic was implementing continuous AI-powered DAST there, looking for incorrect assumptions between two or more services. Clinton argues that AI models are better at the multi-step, cross-component reasoning such flaws demand. His example is Anthropic's February disclosure that Claude, with no version named, discovered and helped fix more than 500 high-severity open-source vulnerabilities.